A coding agent that refactors large repositories feels quick for its first few steps. After a hundred rounds of reading files and running tests, each reply from Claude takes noticeably longer to begin.

Part of that delay comes from how an ordinary Messages API loop works. Every turn uploads the whole conversation again, and the API validates and tokenizes all of it again. Message threads, a beta feature enabled with the `thread` parameter and the `message-threads-2026-08-12` header, keep the conversation on the server briefly so that the agent sends only what is new. Most of the upload, validation and tokenizing work then covers just the latest turn.

The result is smaller requests and a time to first token (the wait before output starts) that stays lower and steadier as the conversation grows. Long agent loops like this one are where threads help most.